An AI agent, a workflow or a security frontier model may need live information about an organization's endpoints, meaning its devices. Open APIs and MCP are the routes by which such real-time endpoint data can be fed to any of them from Tanium Cloud, according to the listing for that endpoint security and management product in the Claude Marketplace.